Before a partner meeting, a venture analyst has to size up a young health insurer that relies heavily on AI agents. He needs three things: how much it raised, what it was valued at, and how many customers it has.

Anthropic's November 10, 2026 article on Curative, part of the series "How startups build with Claude," supplies each one. Curative had raised a $150M Series B at a $1.275B valuation. It had 165,000+ members and 1,200+ employers, and those customer counts are dated December 2025, almost a year before the article appeared. The analyst labels them with that date in his memo.

Both counts matter because Curative sells its health insurance to employers, while members are the people covered by the plan, which launched in 2022.